A bug-bounty inbox uses Claude Mythos 5.2 to summarize submissions for reviewers. The code pastes whatever content comes back straight into the ticket. A few tickets hold no usable summary, and reviewers can't tell whether the model declined or the pipeline broke.

The response has fields that settle this. When Claude Mythos 5.2 declines a request, `stop_reason` is `"refusal"`, and `stop_details.category` gives the category of the refusal. The order of checks matters: both should be read before the response content.

The handler should first compare `stop_reason` with `"refusal"`. On a match, it reads `stop_details.category`, notes it on the ticket and sends the submission to a human reviewer. Only in the other case does it go on to extract the summary from the content.